**Q: What does the Markdown look like for a runbook step that opens Claude Code in our service's repo? Any setup for the engineers?**

Write an ordinary Markdown link whose target is a Claude Code deep link, a `claude-cli://open` URL with a `repo` slug and a URL-encoded prompt in `q`:

```markdown
2. [Open Claude Code in the gateway repo](claude-cli://open?repo=acme/web-gateway&q=5xx%20rate%20is%20elevated%20on%20web-gateway.)
```

Replace `acme/web-gateway` with your service's GitHub `owner/name` slug.

Each engineer needs two things in place before clicking. Their machine must have the `claude-cli://` handler registered, which happens when they send something in an interactive `claude` session. They must also have run `claude` in their local clone or worktree, since `repo` only resolves to a directory Claude Code has seen. The platform rendering the runbook must allow custom URL schemes, which GitHub does not.